Getting started with Claude Code in an hour, scaling a team up through agentic coding patterns, and seeing what an advanced implementation of Claude Code could look like inside an organization are the three aims of one Anthropic webinar series. Because it spans all three, Anthropic describes it as suited to people wherever they are in their use of the tool. The series is the Claude Code webinar series, headlined "From manual coding to multi-agent orchestration."